**Q: Out of habit I run `/reload-plugins` every time I enable something in `/plugin`. A coworker says that's pointless now. Who's right?**

Your coworker, provided you're on Claude Code 2.1.268 or later. That release, dated September 10, 2026, made installing, enabling or disabling a plugin in `/plugin` take effect when you close the menu, so `/reload-plugins` was no longer needed afterwards. The change applies at the moment the menu closes. The VS Code extension got a related change in the same release: its Manage plugins dialog began applying installs, enables, disables and uninstalls to open sessions without a restart.